Users of Tomás's webinar-reminder tool approve access on Zoom and land back on his site with a short value in the address. He is unsure how to turn it into working credentials.

That value is the authorization code. The Zoom plugin's PKCE guide, in Anthropic's knowledge-work-plugins repository, covers the exchange under PKCE (Proof Key for Code Exchange). The callback handler reads `code` from the query and retrieves the stored `code_verifier`, the random secret created before the redirect. It then POSTs a form-encoded body to `https://zoom.us/oauth/token`:

```javascript
const { code } = req.query;
const code_verifier = req.session.pkce_verifier;

qs.stringify({
  grant_type: 'authorization_code',
  code: code,
  redirect_uri: process.env.ZOOM_REDIRECT_URL,
  code_verifier: code_verifier
})
```

Sending the original verifier proves the app possesses it. Zoom checks that its SHA256 hash equals the `code_challenge` sent during authorization.